Marisol maintains the backend of a small ticketing service, and a model has just flagged a security bug in her input handling. She wants to fix it today, but she worries the same bug will creep back in six months. Anthropic's guide "Using LLMs to secure source code" (May 27, 2026), written for teams working with Claude Opus, recommends patching the test-driven way. Before she touches the vulnerable code, Marisol writes a new test that fails against the existing code. She then implements the fix and confirms that the same test passes and nothing else breaks. The guide gives two reasons for this order. Without a test, the fix can silently regress later. It can also be hard to prove after the fact that the bug was ever real.